A developer on a sports-statistics dashboard fetches a stored file from Claude in TypeScript and hands the result straight to a function that expects bytes. The function rejects it, and logging shows an object where the file's content should be.

One step is missing. With the Claude Files API in the Anthropic TypeScript SDK (0.119.0 or later, no beta header), `client.files.download(fileId)` resolves to a response object, not to the bytes themselves. The content comes from a second await, on `response.arrayBuffer()`:

```typescript
const response = await client.files.download("file_011CNha8iCJcU1wXNR6q4V8w");
const content = Buffer.from(await response.arrayBuffer());
```

The first line, called on a `new Anthropic()` client, yields the response for that file ID. The second reads its content and wraps it in a `Buffer`. The dashboard passes `content`, not `response`, to its byte-handling function.